**Q: After adding `projectConfigRoot` to my TypeScript Agent SDK options, my hook scripts stopped starting in the worktree. I thought they always ran from `cwd`.**

That changes once `projectConfigRoot` is set. The option, which requires Claude Code v2.1.275 or later, is the absolute path of the trusted checkout that `cwd` is a worktree of. With it set, hooks, helper scripts such as `apiKeyHelper`, and stdio MCP servers all start with the `projectConfigRoot` directory as their working directory.

For example, with `cwd` at `/path/to/worktree` and `projectConfigRoot` at `/path/to/trusted-checkout`, a hook starts in `/path/to/trusted-checkout`. Review any script that assumes it begins in the worktree. Claude Code also sets `CLAUDE_PROJECT_DIR` to the `projectConfigRoot` path, so that variable points at the trusted checkout too.